**Q: How do I restrict Claude Code's shell commands at the OS level?**

Turn on sandboxing. Claude Code has a sandboxed Bash tool that runs Bash commands with filesystem isolation and network isolation, and you configure it with this command:

```
/sandbox
```

Permission prompts don't give you the same guarantee. The working directory boundary in Manual mode, for example, is a prompt, and once you approve a Bash command it can write anywhere your user account can. Likewise, a deny rule matches a command only as written. Sandboxing restricts Bash commands at the operating system level, and its network isolation doesn't depend on the command text.